Provisioning code needs to know whether a workspace exists after an error. For a Claude Admin API Create Workspace request with a customer-owned Amazon S3 bucket attached (Enterprise Frontier Safeguards, beta), six codes mean that it doesn't. Four are shared with ordinary attach requests: `human_review_on_with_external_storage`, `transcripts_storage_required`, `approval_required` and `baa_confirmation_required`. A fifth is `grant_required`. The sixth is handled by pausing for the number of seconds given in the `Retry-After` header and then resending, and it is named `authorization_check_unavailable`.